**Q: `enforceAvailableModels` is supposed to work in any settings file, but on my work laptop the value in my project settings is ignored. Any idea why?**

Your organization has probably deployed managed settings. The key, which makes the `availableModels` allowlist apply to the **Default** option in Claude Code's `/model` picker, is valid in user, project, local, and managed files. Once an organization deploys any managed settings, though, Claude Code reads `enforceAvailableModels` from the managed source alone and ignores it in your other files. On such a machine the value has to be set in the managed settings. If that's not the cause, confirm that `availableModels` is non-empty and that you're on v2.1.175 or later.